Brightline Motion is a fictitious seed memory in the Deal Desk workshop, a Claude Managed Agents sample in Anthropic's anthropics/cwc-workshops repository. Its lesson is that "integration risk is the silent killer" of M&A deals. From that it draws a rule: any acquisition target running bespoke internal systems must receive an integration-complexity score before the letter of intent (LOI) is signed. The entry closes by telling the reader to "Weight this heavily."